**Before I send a pull request to the Zoom agent skills: my work ends up under the MIT License, right?**

That is correct. The contributing guide for the Zoom Developer Platform Agent Skills, found at `partner-built/zoom-plugin/CONTRIBUTING.md` in the GitHub repository anthropics/knowledge-work-plugins, closes with this statement: "By contributing, you agree that your contributions will be licensed under the MIT License." As the guide words it, the agreement follows from the act of contributing. The kinds of contribution that the guide for the partner-built Zoom plugin describes include fixing typos, adding missing code examples and adding new skills.